`stop_reason: "pause_turn"` reports that a server-tool loop in the Claude Messages API reached its iteration limit. The turn is paused, and the way to continue it is to send the assistant content from the response back to the API. Requests with Resumable Messages enabled are an exception: that beta feature, which lets one turn span several requests, has its own procedure for `pause_turn` that applies instead.